**Q: How are open items sorted in the Claude for Manufacturing Quality Register, and which columns do I get?**

Rows with a customer-escape clock come first in the open items table, with the soonest deadline at the top. The remaining open NCRs (nonconformance write-ups) follow, ordered by age.

The table has nine columns: NCR, part, lot, status, 8D step, owner, due, escape clock, and age in days. The Claude for Manufacturing rules also fix two display details. NCR, part and lot numbers are set in mono. When nobody has assigned an owner to a row, the owner cell reads "unassigned" and is never left blank.